**One legitimate reason for a different prefix**

While designing log events for a Claude Fable 5.2 agent, a developer lists the moments when previously sent conversation content may differ from one Claude API request to the next. Under preserved thinking, which checks replayed thinking against that earlier content, the list has one sanctioned entry. It deserves an explicit name in the logs as the boundary where the change is legitimate, and that entry is compaction.